`AsyncLocalStorageContextManager`, exported by `@opentelemetry/context-async-hooks`, is the OpenTelemetry context manager to register when tracing the Anthropic TypeScript SDK. Its job in that setup is to let the spans that the SDK creates nest under the spans that your own application creates. An instance is registered through `context.setGlobalContextManager`, where `context` comes from `@opentelemetry/api`.

```typescript
import { context } from "@opentelemetry/api";
import { AsyncLocalStorageContextManager } from "@opentelemetry/context-async-hooks";

context.setGlobalContextManager(new AsyncLocalStorageContextManager());
```